**`store.search`**

`search` is the method of the custom `VectorIndex` Python class that runs the final step of the RAG (retrieval-augmented generation) flow in the Claude Academy course "Claude with Google Cloud's Vertex AI". Called with the embedding (numerical vector) of the user's question and the number `2`, it returns the two most similar chunks with their cosine distance scores. Each result unpacks into a document and a distance.

```python
results = store.search(user_embedding, 2)

for doc, distance in results:
    print(distance, "\n", doc["content"][0:200], "\n")
```